When other Claude Code plugins get no patches from `$.vcs.diff`, and almost every event down to each model request is routed through one mod, the cause can be a folder-loaded copy of the organization security mod that kept four hooks it should have lost. Outside the built-in name those hooks block nothing, yet they are always treated as present. The fix is to remove `state.set`, `turn.step`, `tool.run` and `!ui.resolve`, the first four hooks, from that copy of `sec-default`.